**Worked example: scoring three questions, then 900**

The Claude Cookbook's agentic search harness for the Messages API (Python SDK) evaluates a question set with two of its own functions. `sample()` runs the search agent on one problem. `grade_response()` asks a fixed grader model to compare the final answer with the gold answer, and it returns precision, recall and F1.

```python
rows = []
for q in SAMPLE_QUESTIONS:
    r = sample(q["problem"])
    g = grade_response(client, GRADER_MODEL, q, r["text"])
    rows.append(
        {
            "id": q["example_id"],
            "tool_calls": r["tool_calls"],
            "in_tokens": r["usage"]["input_tokens"],
            "out_tokens": r["usage"]["output_tokens"],
            "f1": g["f1"],
            "answer": g["extracted_answer"][:60],
        }
    )
df = pd.DataFrame(rows)
print(f"\nMean F1: {df['f1'].mean():.2f}")
```

With `claude-sonnet-5-5` answering and `claude-opus-4-6` grading, the three DeepSearchQA-format demo questions produced this table:

| id | tool_calls | in_tokens | out_tokens | f1 |
|---|---|---|---|---|
| demo-0 | 11 | 312 | 10503 | 1.0 |
| demo-1 | 7 | 208 | 9768 | 1.0 |
| demo-2 | 3 | 104 | 1592 | 1.0 |

Mean F1 was 1.00, and the totals were 624 tokens in and 21,863 tokens out. The input total is small because prompt caching was on. In that case `usage.input_tokens` counts only uncached billed input. Most of the actual context arrives as cache reads, which are reported in a separate field, `usage.cache_read_input_tokens`.

Moving from three questions to the 900 of DeepSearchQA means replacing `SAMPLE_QUESTIONS` with the full dataset and adding concurrency. Wrapping `sample()` in a `concurrent.futures.ThreadPoolExecutor` works because the Anthropic Python client is thread-safe, and the SDK's built-in retry already handles 429 and 529 errors. With 50 concurrent workers, DeepSearchQA-900 completes in roughly 2 hours.